An assignment of configuration values that stops a security check from running, or makes it trivially true, still has to pass a screen. It is dropped if it includes a switch that plainly describes itself as disabling the feature, or if the developer already anticipated the joint effect through a rejection, a warning or documentation. Whatever remains is reduced to its minimal disabling set, which must contain two or more options to make a finding. This screening happens in step 4 of the configuration interaction audit in the Claude Security plugin for Claude Code.